**First-day checklist: getting a Claude reply from Python on a new laptop**

Work through these four checks in order before writing application code against the Claude API with the Anthropic Python SDK.

1. *Interpreter and package.* Confirm that the machine has Python 3.10 or later, because the SDK requires it. Then run `pip install anthropic`. If you copy snippets from a project written for a 0.x release, compare them against the breaking changes in the v1 migration guide at github.com/anthropics/anthropic-sdk-python/blob/main/MIGRATION.md.

2. *Key storage.* Write your key into a `.env` file rather than into a Python module, and use the python-dotenv package with it, so that the key isn't stored in source control:

```
ANTHROPIC_API_KEY="my-anthropic-api-key"
```

3. *Client.* The `Anthropic` class takes an `api_key` argument, but its default is whatever the `ANTHROPIC_API_KEY` environment variable holds. Once that variable is set, empty parentheses are enough.

4. *Smoke test.* Send one request and print the answer:

```python
from anthropic import Anthropic

client = Anthropic()

message = client.messages.create(
    max_tokens=1024,
    messages=[{"role": "user", "content": "Name three uses for a paper clip."}],
    model="claude-opus-5-6",
)

for block in message.content:
    if block.type == "text":
        print(block.text)
```

The loop at the end is there because the reply is not a bare string. `message.content` holds content blocks, which are the typed pieces of the model's output. The script looks at each block's `type`, and for those equal to `"text"` it reads the words from `block.text`. Seeing an answer in the terminal confirms that the interpreter, the package and the key all work together.